The `cold-start-interview` skill in the law-student plugin, part of Anthropic's claude-for-legal repository, makes an offer once the practice profile is written: "Want to see what I can help with?" If the user says yes, Claude is to show a specific, tailored list of what the plugin does best, not a generic template. The single offer tells the user both what to do first and what the plugin can do. It is skipped when the user already named a concrete first task during the interview.